A 73% cost increase was the outcome of one attempt to keep an agent's prompt small. The agent triaged 20 issues on Claude Sonnet 5 for $0.42 USD a run with prompt caching and input trimming alone, in Anthropic's measurement of August 19, 2026. The added setting waited for the prompt to cross 20,000 tokens, removed at least 2,000, and retained the three most recent tool uses. That setting was context editing, and the result applies to this short job at these thresholds.